In the message bus multi-agent pattern, a router delivers published events to the agents subscribed to them, and its accuracy is critical. According to Anthropic's "Multi-agent coordination patterns," if the router misclassifies or drops an event, the system fails silently, "handling nothing but never crashing." Anthropic also notes that LLM-based routers provide semantic flexibility but introduce their own failure modes.